**If HIPAA is turned on for the whole org, it applies to every Claude Code session our developers start, correct?**

That's a risky assumption. The HIPAA configuration takes effect in a Claude Code session only when both of these hold: the developer signs in with a Claude Enterprise account, and Claude Code connects directly to the Claude API.

On any other connection, developers can keep using Claude Code, but it doesn't apply the HIPAA configuration. A working session therefore isn't evidence that the configuration is in effect.

To check a computer, open a terminal, run `claude`, and enter `/status` at the prompt. For a Claude Enterprise account, `Login method` reads `Claude Enterprise account` and `Organization` shows your organization.